**Which copy runs, and where a save lands, with nested `.claude/` directories**

Proximity to the working directory settles both questions for Claude Code dynamic workflows, the scripts that coordinate many subagents, in a monorepo with several `.claude/` directories. Among same-named project workflows, the nearest one wins, although workflows are loaded from each level between the working directory and the repository root. A project save goes to the nearest existing workflow directory on that path, falling back to the repository root when there is none yet. The directory in question at each level is `.claude/workflows/`.